**Q: I've built a few multi-step skills, and I'm curious how the clinical-trial-protocol skill in anthropics/healthcare manages its instruction files. Does it load them all up front and run steps in parallel for speed?**

It does neither. The clinical-trial-protocol skill uses lazy, on-demand loading. Each step has a subskill file containing its instructions, and the skill tells Claude to read that file only when the step is about to execute, never in advance or "to prepare." For example, `references/01-research-protocols.md` is read only when Step 1 needs to run. The skill's stated reason is that pre-reading all subskills wastes context and memory. It also tells Claude to run steps sequentially rather than in parallel, with protocol development Steps 2, 3 and 4 executed in order.